`ant profile activate default` prepares a terminal session for a Terraform configuration that manages both organization resources and Managed Agents resources on the Claude API. Such a configuration has two blocks for Anthropic's Terraform provider, each holding only the access it needs. The block without an alias handles every resource that has no `provider` line, and at a terminal it authenticates with the active profile, which should be a workspace login. If no profile named `default` exists yet, log in to create one instead.

```sh
ant profile activate default
# or, with no profile named default:
ant auth login --profile default
```